A player of an online chess trainer writes in to ask whether the site is still tied to her Claude account, and the developer has only her user identifier to go on. With Sign in with Claude (beta), the place to look is the **User events** tab, reached by opening the app from the OAuth apps page in the Claude Console with the Admin role. The tab shows each sign-in from the last 28 days, along with its **Connection ID** if it has one. That ID identifies a sign-in connection, the lasting link between the app and a Claude account. When the sign-in used the `openid` scope, the **Identity** field shows the `sub` from the player's ID token claims. The developer finds her `sub`, reads the Connection ID, and checks whether the **Overview** tab lists it as active.